Once you have an issuer URL such as `https://acme.secretsmgr.cyberark.cloud/api/swa/trust-domains/prod.example.com` for an Idira Secure Workload Access (SWA) trust domain, Claude Platform has to be told about it before Workload Identity Federation can work. Put the URL in `issuer_url`, pick a `name`, and set the `jwks` type to `discovery`:

```json
{
  "name": "swa-prod",
  "issuer_url": "https://acme.secretsmgr.cyberark.cloud/api/swa/trust-domains/prod.example.com",
  "jwks": { "type": "discovery" }
}
```

The resource that these values define is the federation issuer.